Offering to wait, or inviting the user to redirect the work, is a cue that Claude Fable 5.2 can be prompted to catch in itself and replace with progress on the next part of the task. Persistence has a stated limit, though: "This does not override the need for confirmation on risky or destructive actions." Both instructions belong to Anthropic's "Finishing work" system prompt text, whose opening asks the model to be persistent and not stop while requested work is still owed.